**Interpreting a failed message to an MCP server**

A JSON-RPC code like `-32602` on a Claude API MCP client span means the MCP server returned that error, and this case takes priority. Next in order comes a Messages API request that failed first, which contributes its own error type, then `tool_error` for a `tools/call` request or related message. Last are failures to connect or to list tools. The Messages API reports those as `invalid_request_error`, or `tool_error` if it was connecting for a tool use. Managed Agents reports `mcp_authentication_failed_error` for failed authentication and `mcp_connection_failed_error` for the rest. The OpenTelemetry attribute is `error.type`.